A wedding-planning startup handed its new backend developer a string that begins with `sk-ant-api03-` and told her to try Claude from the command line. She wants to know where the string goes.

It is a Claude API key, the kind issued in the Claude Console at https://platform.claude.com/keys/api-keys. The `ant` CLI reads it from the `ANTHROPIC_API_KEY` environment variable:

```bash
export ANTHROPIC_API_KEY=sk-ant-api03-...
ant models list
```

She should also ask how the key is scoped. A personal or service account key that is scoped to the organization needs a workspace to run each command in. She names it with the `ANTHROPIC_WORKSPACE_ID` environment variable or the `--workspace-id` flag, and the value must be an ID of the form `wrkspc_...`.